Clients need a change too when self-hosted Claude Managed Agents goes back to version 0.17 or older, releases that have no workload authorization grants (the beta feature that gets agents OAuth access tokens). Those releases refuse one beta name when it arrives on environment requests or skill requests. Any client that includes it, whether in the `anthropic-beta` header or through the `ant` CLI's `--beta` flag, should drop it. The name to remove is `self-hosted-2026-12-01`.